Chat, share, recording and transcription are examples of the helper-based features that a React Native video app may need. When a team needs such features, is building for iOS/Android with the `@zoom/react-native-videosdk` package, and wants full control of the user experience rather than the Zoom Meeting UI, its project matches a flow documented in the partner-built Zoom plugin for Claude. That flow is the use case called React Native Video Sessions, found in the anthropics/knowledge-work-plugins repository.